A business school lecturer needs a short example for a class on how startups change direction. She wants a company that began by fixing an everyday annoyance and later found that new technology opened a larger opportunity.

Lex, an AI-powered writing platform that uses Claude, followed that order. According to Anthropic's case study, the Lex team initially focused on improving the user interface for writers. They addressed pain points such as cumbersome track changes, the feature that records edits to a document.

The team soon realized that generative AI could enhance the writing process itself. The case study names three benefits they saw: instant feedback, idea generation and personalized learning. For her slide, the lecturer can show two stages, with interface work for writers coming first and the recognition of what generative AI could offer coming second.